An organization running Claude Desktop with the local Microsoft 365 connector may want to adjust what Claude can read, allow it to make changes, or keep content with certain sensitivity labels out of its reach. All three needs are handled in one place. The administrator edits the connector's entry in `managedMcpServers`, where read scopes (Microsoft Graph permissions) can be changed, write scopes can be granted, and content can be blocked by sensitivity label.